**The add-on isn't available at this company yet**

Hannah, a sales rep at an insurance brokerage, wants Claude Cowork to review her open deals before Monday. A friend told her to add the Sales plugin first, but her admin manages plugins and it isn't available. She assumes she has to wait.

She doesn't. The Sales plugin is optional for a pipeline review in Claude Cowork. It supplies `/pipeline-review` and other forecast-hygiene skills as a starting point, but the review prompt works without it.

Hannah skips the plugin step, drags her pipeline export, last week's review doc and her stage definitions into one folder, and points Cowork at it. Then she asks in plain words for each open opportunity to be scored on stage hygiene, real next step and time in stage, with at-risk deals flagged and a manager-ready review doc written.